**I run a two-person bakery. Does Anthropic have any learning material aimed at businesses like mine?**

Yes. Claude Academy has a collection called "Claude for small business", and its resources are designed to help small businesses get the most out of AI. The collection is framed around the kind of work that millions of small businesses already hand to AI every day, such as managing finances and developing marketing materials. It is at https://academy.claude.com/collections/small-business. Inside you will find a "Start here" group of three resources, covering AI collaboration skills and the Claude for Small Business plugin, plus a set of short tutorials about working with Claude.